Organizations that use zero data retention for Claude Code remain on their current configuration, Anthropic said on October 23, 2026. More generally, Claude Enterprise admins decide access by role and handle the rollout in Organization settings. The rollout in question is that of the unified Claude experience, which makes chat and Cowork one Claude on web, desktop, and mobile.